**Our support bot runs on Claude Managed Agents, and customers complain that it freezes during long report exports. Is the only fix to make the export tool faster?**

No. Async tools in Claude Managed Agents are built for this situation, where a slow tool leaves users unable to ask the agent anything for minutes until it returns. With the feature on, the agent makes its tool calls from short scripts that it writes. It can keep working and respond to messages while those calls run, so a customer can ask a follow-up question during the export.

Managed Agents is in beta, under the header `managed-agents-2026-04-01`. You turn async tools on when you create a session, and your client then answers each tool call when that call's event arrives.